If `git push` is rejected at the end of a GitHub Actions job that applied Claude API resources with the `ant` CLI, look at the branch rules. A rule against direct pushes to the default branch also stops the workflow's own `claude-lock.json` commit, and without that lockfile the next `ant apply` run either recreates the new resources or refuses to apply. Two changes allow the push: grant a GitHub App bypass permission in the ruleset, then supply the app's installation token as `token` in the workflow's `actions/checkout` step.